`outputTokens` is the property that reports how many output tokens a streamed Claude API response used, and in the Anthropic PHP SDK it sits on the `usage` object of the accumulated message. That message comes from a `MessageAccumulator` that was fed every stream event, and it carries the stop reason as well. Confirm with `isComplete()` that the stream did not end early before fetching it.

```php
if (!$accumulator->isComplete()) {
    throw new RuntimeException('The stream ended early');
}
$message = $accumulator->message();
echo $message->usage->outputTokens, "\n";
```